**The `plugins/` directory in anthropics/financial-services**

`plugins/` is the directory of the anthropics/financial-services repository that holds its plugins, and it has three parts:

```
plugins/
├── agent-plugins/
├── vertical-plugins/
└── partner-built/
```

`agent-plugins/` contains the named agents, with one self-contained plugin per agent. `vertical-plugins/` contains the FSI (financial services industry) verticals, which hold skill sources, commands and MCPs (Model Context Protocol connections). `partner-built/` contains plugins from partners, namely LSEG and S&P Global.